Two kinds of approval from Anthropic decide who may use this beta feature on Claude Platform on AWS and for what. The first concerns eligibility: without it, the organization submits an application before going further. The second concerns customers: a company that wants to offer the feature to its own customers needs Anthropic to approve that, and otherwise use stays internal to the organization. Both limits belong to Enterprise Frontier Safeguards, abbreviated EFS.